**`context: fork` in Claude Code skills**

`context: fork` is a frontmatter setting that runs a Claude Code skill in isolation. Claude Code starts a new subagent of the type named in the `agent` field and gives it the skill content as its prompt.

```yaml
---
name: deep-research
description: Research a topic thoroughly
context: fork
agent: Explore
---
```

The subagent doesn't see the conversation history, so the instructions in the skill have to stand on their own.